**`capabilities.code_execution`**

The top-level `capabilities.code_execution` entry in the Claude API's beta Models API tells whether code that a model runs in the code execution tool can call the request's other tools. Programmatic tool calling works this way, as does dynamic filtering for web search and web fetch. Support for the code execution tool itself is reported elsewhere, in `capabilities.server_tools.code_execution`.

```json
{
  "capabilities": {
    "code_execution": { "supported": true },
    "server_tools": {
      "code_execution": { "supported": true }
    }
  }
}
```